Memory dumps that Windows Error Reporting made earlier for Claude Desktop on third-party (3P) can still be on a Windows device, possibly with conversation text or a credential inside. The ones to clean up are recognizable by name: subfolders containing `Claude` or `claude.exe`. Delete those subfolders from `%ProgramData%\Microsoft\Windows\WER\ReportQueue`, which is an example of where Windows keeps such dumps rather than necessarily the only location.